In a worked example from the claude-for-manufacturing plugin's consolidated dataset contract, 240 units of PN-4471-B sit in finished goods and 60 are still at cell B. One part in two locations produces two rows, and containment reads them that way:

```
Fairview,netsuite,inventory/FG-A12,2026-09-08T06:10:00-04:00,matched,,
PN-4471-B,PN-4471-B,FG-A12,240,each

Fairview,netsuite,inventory/WIP-CELL-B,2026-09-08T06:10:00-04:00,matched,,
PN-4471-B,PN-4471-B,WIP-CELL-B,60,each
```

These rows belong to the `inventory` tab, where quantity means on-hand stock at one location. Good and scrapped output are kept elsewhere, as `qty_good` and `qty_scrap` on the `production_output` tab, each with its `uom` (unit of measure).